**Our code goes back decades, and one system breaks constantly. Since it hurts the most, shouldn't we point AI at that one first?**

Anthropic's authors advise against it. In "The path to an AI-native SDLC," an article on using AI across the software development lifecycle, they describe a decades-old codebase as "the hardest case we see" and say not to begin with the most fragile system. They recommend opening with a small task instead, and their examples are test coverage, on-call triage or a single migration. For the larger effort, they point readers to Anthropic's guide on preparing for AI-driven code modernization.